**Getting a checkable answer while the code's author is away**

A question about export retry logic lands in a Slack channel, and the engineer who wrote that logic is out. The answer can come from the code itself: Claude Tag clones the admin-granted GitHub repository named in the message, reads it, and replies in the thread. To make the reply verifiable, end the message to `@Claude` with "Name the files involved." Readers then have specific files to open and compare against the explanation.